**`user.id` blank on Claude API spans. Where do I look?**

Four places, assuming you send the ID as a `user.id` entry in OpenTelemetry baggage through the Anthropic SDK.

1. **Propagator.** The W3C baggage propagator has to be registered with OpenTelemetry. C# is the one SDK where you skip this.
2. **Context manager.** TypeScript applications also need a context manager registered.
3. **The value.** An ID with an email address inside it is dropped by the API to protect user privacy, so switch to an opaque one such as `4f2a`.
4. **Your organization.** Under a HIPAA or FERPA data-handling restriction with Anthropic, the API leaves `user.id` unset, even when the first three items are correct.